**Q: After a strict tool call on the Claude API, which part of the response do I read to get the arguments for my function?**

Read the `input` field of the `tool_use` block. With strict tool use (`strict: true` on the tool definition), the validated arguments are at `response.content[x].input` in the Python SDK, where `x` is the position of the block in the content list. A call from `claude-opus-5-6` to a weather tool looks like this:

```json
{
  "type": "tool_use",
  "name": "get_weather",
  "input": {
    "location": "San Francisco, CA"
  }
}
```

Here `name` tells you which function to run, and `input` holds its arguments. Confirm first that the stop reason is `tool_use`, since that is the condition under which `input` strictly follows your `input_schema`.